Request options are the second argument of `client.messages.create` in the Anthropic TypeScript SDK, and they hold OpenTelemetry settings that apply to a single call. The first argument is the request body, with `model`, `max_tokens` and `messages`. The conversation ID stays out of that body and is written as `openTelemetry.conversationId` in the options object.

```typescript
const message = await client.messages.create(
  { model: "claude-opus-5-6", max_tokens: 1024, messages: [{ role: "user", content: "Hello, Claude" }] },
  { openTelemetry: { conversationId: "conv_42" } },
);
```